**I defined my own `lookup_order` tool for a Claude Managed Agents agent. What tells my backend that the agent wants it, and how does the answer get back?**

The signal is the `agent.custom_tool_use` event, which means that the agent invoked a custom tool. Before your backend does anything, read the event's `evaluated_permission` field. That value is how you see whether to run the call and send a result, so the arrival of the event is not an instruction to execute on its own.

When the call is yours to run, execute `lookup_order` and return its output in a `user.custom_tool_result` event, sent to `POST /v1/sessions/{id}/events`. Don't wait for `agent.tool_result` here: that event reports results from built-in tools.